**Choosing a foundation model for a data agent: the questions Matillion asked**

Matillion, a data integration company, selected Claude as the model behind its assistant Maia after 18 months of testing across multiple model providers. The findings below are Matillion's own, as reported in Anthropic's case study, which does not name the model versions tested.

1. **Which capabilities matter?** Matillion's evaluation framework measured three: understanding proprietary domain-specific languages, multi-step reasoning for complex data operations, and reliable tool-calling decisions. Claude consistently outperformed the other models across all metrics in that testing.

2. **Can the model sequence work?** Autonomous pipeline management depends on picking the right tools and ordering complex operations. Matillion found Claude's reasoning and tool-calling strong on this point.

3. **What happens at upgrade time?** Matillion saw stable performance across model versions, so it could move to newer Claude releases without re-engineering its entire prompt architecture.

4. **How much steering is needed?** The team reported consistent behavior and said it never had to "fight" the model to reach the outcomes it wanted.

5. **How is the finished assistant measured?** For Maia itself, Matillion used three LLMs in concert: one ran Maia, a second played the tester, and a third judged the outcomes. Time taken, tool selection accuracy and token consumption were tracked across scenario sets.

Julian Wiffen, Chief of AI and Data Science at Matillion, called the decision "entirely data-driven." In his words: "We tested multiple models side by side, and Claude consistently delivered the best results for both accuracy and reliability."